The AI Adoption Assessment, found on Anthropic's Life sciences AI adoption index page, is a set of nine questions. They cover areas including executive commitment, data infrastructure and regulatory readiness, and the answers produce an AI adoption score for the organization. That score determines what comes next: insights and next steps specific to the organization's stage, whether it is building the foundation, running early pilots or ready to scale.